Aisha's startup sells scheduling software to dental clinics. She has been trying out reminder wording by chatting with Claude herself, and now she wants that ability inside her own application, available to her customers. She has never made a programmatic call to a language model and needs a path that ends in a live release.

Claude Platform is the Anthropic product for building Claude into one's own products. It takes developers from a first call to production using three pieces: the API, Claude Console, and MCP. Because Aisha's goal is a feature in software that she sells, Claude Platform is the fit, and her starting point is that first API call. Claude Academy, Anthropic's free education site at academy.claude.com, has learning material on Claude Platform.